Shopify orders and Stripe refunds are two examples of ecommerce actions that a support chatbot can carry out, and generating and capturing leads is another task it can take on. Captured leads then go to the business's CRM, its customer relationship management system, or to Zapier. All of these abilities are claimed by Chatbase for its AI customer support agents, in the listing for the Chatbase plugin in the Claude marketplace.